**Worked example: reviewing first, then acting, with ActiveCampaign in Claude**

According to its Claude marketplace listing, the ActiveCampaign connector supports a two-stage pattern. A user reviews past campaigns and customer activity to plan the next move, and then builds and revises the work directly in the ActiveCampaign account. This example maps that pattern onto tool names from the listing. The pairing of tools to steps is inferred from the names, which the listing presents without parameters or descriptions.

Suppose a marketer wants to mark a group of leading contacts for a follow-up.

*Stage one: review.* Several contact tools have names that point to reading data:

```
list_contacts
get_contact
get_top_contacts
get_contact_score_values
list_contact_activities
```

The marketer might start from `get_top_contacts`, then look at scores through `get_contact_score_values` and activity through `list_contact_activities`. Before creating anything, the tag tools `list_tags`, `get_tag`, and `get_contact_tags` fit the question of which tags already exist and which a contact already carries.

*Stage two: build and revise.* If no suitable tag exists, `create_contact_tag` is the name that matches making one, and `add_tag_to_contact` matches applying it. Should a contact record need correcting along the way, the connector has both `update_contact` and `create_or_update_contact`. If the marketer instead needs to bring in many contacts at once, there are two bulk import tools, `bulk_import_contacts` and `bulk_import_status_list`.

Changes in the second stage are made directly in the account, as the listing states.